A fleet-tracking service requests its own identity tokens from the company's identity provider and swaps them for Claude API access. To save round trips, the developer fetches one JWT, stores it in a variable, and wraps the swap in a retry loop. Retries now fail with `jti_reused`.

That swap is the token exchange in Workload Identity Federation, where a JWT is posted to `POST /v1/oauth/token` in return for a short-lived Anthropic access token. By default, a JWT with a `jti` claim can be exchanged only once, and retry loops are the usual cause of reuse: they resend a token that was already exchanged.

A workload that fetches its own tokens should mint a fresh JWT for each exchange. The fix is to move the call to the identity provider inside the loop and drop the cached copy, so that every attempt presents a JWT that Anthropic has not exchanged before.